When your Claude Code user settings contain a `sandbox.filesystem.ask` entry (a path that needs your approval) that blocks reads, some of a repository's read exceptions are dropped, such as the ones at or inside that path. The repository's exceptions can also be excluded if managed settings or `--settings` carry a read deny like `denyRead`, or certain other keys. The exceptions affected are the repository's `sandbox.filesystem.allowRead` entries.